**The three states of the `workflows` member**

`workflows` is the member of a `multiagent_20261001` block that controls dynamic workflows, the background runs of many agents in phases, on a Claude Managed Agents (beta) agent. It can be written or left out:

- `"workflows": {"type": "enabled"}`: on.
- `"workflows": {"type": "disabled"}`: off.
- No `workflows` member: on, because enabled is the default.

```python
multiagent={"type": "multiagent_20261001", "workflows": {"type": "enabled"}}
```

Writing `enabled` explicitly is recommended even though it matches the default. Amazon Bedrock does not accept this type.